**Does `program_error` always mean the agent wrote buggy code?**

*A Claude Managed Agents run ended with it, and I assumed the generated workflow had a bug.*

A code failure is only one possibility. In the Claude Managed Agents beta, a workflow is a program the agent writes to run many agents in session threads, and `program_error` means that the workflow failed in one of these ways:

- Its code failed.
- It broke a rule for workflows, other than a limit.
- One of the run's threads failed or couldn't be created, and the workflow let that end the run.

In the third case, the cause can lie outside the code, such as a model or MCP server failure that made a thread fail. Check the failing thread's stream for a `session.error`.